`orchestration_mode.py`, the Python orchestration mode example for the Claude API, should be launched from the directory in which you want its agents to work. Orchestration mode is a session-level switch under which the model fans substantive tasks out to parallel subagents. For a code review, the root of the repository is a suitable starting place:

```bash
python orchestration_mode.py "Review this repository for flaky tests and propose fixes."
```